Rushing through onboarding for a new customer, an integrations engineer named Felix considers registering the customer's encryption key now and linking it to that customer afterwards. He asks a colleague whether the link can wait.

It cannot. In the Anthropic Terraform provider, the `anthropic_external_key` resource has an optional `user_profile_id` argument that binds the key to a user profile, which represents one of your customers. The field should be omitted only for your organization's own key, never for a customer's.

The reason is that the omission is permanent. A key created without a user profile ID can't be attached to a Workspace that has a user profile, and a user profile can't be added to the key later. Felix therefore needs the customer's user profile ID in hand and sets `user_profile_id` when he first creates the key.